**`sessionIdleTimeoutMins` and `autoLoadMutliStream`**

`sessionIdleTimeoutMins` is an `unsigned int` field of `ZoomVideoSDKSessionContext`, the structure used to join a session in the Zoom Video SDK for Windows. It defaults to 40 minutes, and 0 means the session never times out. The next field, `autoLoadMutliStream`, is a boolean that auto-loads multiple streams, and its name is written with "Mutli" rather than "Multi". The Zoom plugin's reference in Anthropic's knowledge-work-plugins repository declares:

```cpp
unsigned int sessionIdleTimeoutMins; // 0 = never timeout, default 40
bool autoLoadMutliStream;            // Auto-load multiple streams
```